**What the claude-quickstarts `agents` project demonstrates**

The `agents` project in anthropics/claude-quickstarts demonstrates how to build effective agents with the Claude API. Its README links that goal to Anthropic's engineering article on building effective agents, at https://www.anthropic.com/engineering/building-effective-agents. The central point of the project is that sophisticated AI behaviors can emerge from a simple foundation, which the README names as "LLMs using tools in a loop", LLMs being large language models.